**"Always allow" for saved logins**

"Always allow" is a setting that a user can apply to a saved login for Claude's browser tasks, the beta feature Anthropic announced on Dec 18, 2026. With it, Claude can sign in to the site without asking in most cases. The setting changes who can reach the password: for logins set to "Always allow," Anthropic holds the encryption key and can open the password. By default, a saved password is instead locked with the user's passkey, and the user approves each sign-in.